**Q: A coworker told me that AI making things up was an early problem and newer versions of Claude have fixed it. True?**

Only partly. Anthropic has seen improvements on hallucinations, the errors in which an AI makes something up, with each new version of Claude, and it has put a lot of work into reducing them. They are not gone, though. Claude still sometimes hallucinates.

Anthropic describes hallucination as an ongoing challenge for the entire AI field and says it is not at all a solved problem. Your coworker is right that things have improved and wrong that checking is no longer needed, particularly for specific numbers, dates and citations.